Replaying a conversation that delivers citable search results both up front and through a tool takes three turns in the Claude Messages API. The user sends a `search_result` block and a question, the assistant calls the tool, and the user returns a `tool_result` with the same ID and a second result. In the Python SDK, one `client.messages.create` call carries them all:

```python
def result(source, title, text):
    return {"type": "search_result", "source": source, "title": title,
            "content": [{"type": "text", "text": text}],
            "citations": {"enabled": True}}

call_id = "toolu_01A09q90qw90lq917835lq9"
client = Anthropic()

response = client.messages.create(
    model="claude-opus-5-6",
    max_tokens=1024,
    tools=[{
        "name": "search_knowledge_base",
        "description": "Search the company knowledge base for information",
        "input_schema": {"type": "object",
                         "properties": {"query": {"type": "string"}},
                         "required": ["query"]},
    }],
    messages=[
        {"role": "user", "content": [
            result("https://docs.company.com/overview", "Product Overview",
                   "Acme Dashboard supports real-time alerting."),
            {"type": "text", "text": "What does Acme Dashboard do, and what does Starter cost?"}]},
        {"role": "assistant", "content": [
            {"type": "tool_use", "id": call_id, "name": "search_knowledge_base",
             "input": {"query": "Acme Dashboard pricing plans"}}]},
        {"role": "user", "content": [
            {"type": "tool_result", "tool_use_id": call_id, "content": [
                result("https://docs.company.com/pricing", "Pricing Plans",
                       "The Starter plan is $10 per user per month.")]}]},
    ],
)
```